On the sprint board of a seed-catalog company sits a ticket: "tidy up the workers after the bulk description rewrite." The rewrite is driven by a program the lead agent wrote, which starts a worker for each plant variety.

That ticket can be closed without code. In Claude Managed Agents (beta), this setup is a workflow run: the server runs a workflow, a program written by the primary thread's agent, and the run creates session threads. The server archives those threads itself. A client doesn't need to archive them, and it can't while the run is open.

Run threads are also exempt from the limit of 25 child threads, so they don't crowd out other subagents. If the app already has an archiving routine for ordinary subagent threads, have it skip any thread whose `workflow_run_id` is set; that field is null on all other threads.